The principle of least privilege, as it applies to MCP clients, means requesting only the scopes that are necessary for the operations the client intends to perform. Model Context Protocol (MCP) authorization for HTTP-based transports, version 2026-07-28, says that clients SHOULD follow it when they implement authorization flows. A scope here is a permission requested during authorization, such as `files:read`.